Five steps take a content request from first reading to a checked, explained draft in Tribe AI's Brand Voice plugin for Claude Cowork. Claude begins by analyzing the request, then applies the brand's voice constants (the personality held fixed everywhere), and after that flexes tone to suit the context. Generating the content comes fourth. Validating and explaining closes the sequence. This is the enforcement workflow of the plugin's skill called brand-voice-enforcement.